# Worked example: one owner's growth pulse, with five snags

This illustrative run applies the rules of growth-pulse, a skill in Anthropic's Small Business plugin that has Claude write a growth brief. The owner has QuickBooks and Mailchimp connected and uploads a CRM export in place of HubSpot.

**A missing column.** Claude reads the header row and maps the columns, since uploaded files are a first-class mode. The file has no source column. The skill has Claude name the absence instead of quietly dropping the view: "there's no source column, so I can't break leads out by channel".

**Funnel arithmetic.** Suppose 10 deals were resolved and 4 were closed-won. Win rate is 4 divided by 10, or 40%. If the won deals took 10, 20, 30 and 60 days from create to close, cycle time is their median, 25 days, with only won deals counted. An open deal with a past close date is stalled, as is one with no activity in 14+ days.

**A repeated customer.** One customer has jobs, so the QuickBooks sales-by-customer summary shows a parent summary row and a total row with the same amount, both in its top-customer list. Claude filters rows whose metadata type marks them as a total before ranking, which avoids inflated concentration.

**A send request.** The owner asks to email subscribers. Mailchimp is read-and-draft only in this plugin, with no send path. Its planner refuses single-campaign requests and makes only multi-channel plans, and the audience list counts as unexportable unless a call returns it.

**A failed call.** All calls went out in one batch, and one failed. It is listed once in the appendix, never mid-brief.